The /kb-article skill in Anthropic's customer-support plugin gives linking advice for two kinds of knowledge base article. FAQ articles, which offer a quick answer to a common question, should link to detailed articles, using wording such as "For a full walkthrough, see [Guide to X]". Known issue articles, which document a known bug or limitation, should link to their workarounds, and the skill says to keep the chain from problem to solution short.